**Q: Gradle line for the Claude API Java SDK?**

```groovy
implementation("com.anthropic:anthropic-java:3.24.0")
```

That coordinate breaks down into the group `com.anthropic`, the artifact `anthropic-java` and the version `3.24.0`. A Maven build declares the same three values as `groupId`, `artifactId` and `version`, so Gradle and Maven projects pull in the same Anthropic library. After Gradle resolves it, you can create a client with `AnthropicOkHttpClient.fromEnv()` and send requests to Claude. Projects that use a cloud platform add a second artifact for it, such as `anthropic-java-vertex`, with a matching version number.